`group.inference_geo` reports the inference region of a row's usage or cost in the Claude API's Get Cost By Dimension response (`GET /v1/organizations/analytics/cost`, a beta endpoint). Its values are `global` and `us`. The field is null unless `inference_geo` is included in `group_by[]`. In a grouped report it can still be null where the region is not set; those are the same rows that the filter `inference_geos[]=not_available` matches.